**A fresh tool and a fresh script, launched on the same day**

A bike-share operator wrote a dock availability tool and immediately let Claude Opus 4.6 call it from scripts. The rebalancing suggestions are wrong, and nobody knows whether the tool or the script is to blame. Only final answers were saved.

With programmatic tool calling on Claude Platform, Claude's code invokes tools inside a code execution container (`code_execution_20260120` or later), and only the final code output enters Claude's context. Final answers alone therefore reveal little about the steps in between.

Two debugging habits apply. Each tool should be tested independently before programmatic calling is enabled for it, so the operator should run the dock tool alone with known stations and confirm its output. The application should also log all tool calls and results. With that log, the team can track the flow and find the call where the numbers first went wrong.